Reducing future ticket volume is the aim behind one feature of Customer Support, a plugin in the Claude marketplace. Once an issue has been resolved, the plugin can convert it into a knowledge base article. A support team that wants self-service content made from a resolved case uses the command `/kb-article`.

```
/kb-article
```